**The `thinking` parameter on models where thinking is off by default**

`thinking` is the Claude API request parameter that configures Claude's reasoning before an answer. On some Claude models it is also the switch: thinking stays off until the request sets `thinking`, and responses contain no thinking block before then. The default differs across models. Claude 5 and later models think by default, so check which thinking types and defaults apply to the specific model that the request names.